Read `opentelemetry-0_33` character by character: the word `opentelemetry`, a hyphen, `0`, an underscore, `33`. It is a Cargo feature (an optional crate part) of the Anthropic Rust SDK, which is in beta. Once it is on, the SDK emits a span for each request to the OpenTelemetry tracer provider that your application registers.

```bash
cargo add anthropic --features opentelemetry-0_33
```

The setup is shown under `telemetry` in the reference at https://docs.rs/anthropic.